**`version` on coordinator entries: present or absent**

`version` (C#, Go: `Version`) names which version of an agent an entry in a coordinator's agent list refers to. A coordinator is the agent that lists other agents in a multiagent setup. When you update that list in Claude Managed Agents on Amazon Bedrock (beta), an entry sent with no `version` moves to the agent's latest version. An entry meant to remain on its current version has to be resent with its `version` value, and since the update replaces the list, that applies to every such entry.